To speed up adoption of Claude across its teams, one financial services company had colleagues demonstrate real-world applications to each other. These sessions, called "AI Salons," began in the second month of a structured two-month rollout of Claude Enterprise. The month before, the company had built searchable databases of successful prompts, Claude Projects and Claude Artifacts for sharing knowledge. Anthropic's case study attributes this rollout to Chronograph, the private equity analytics platform.